**Release pipeline setup: order of preference for a replacement version**

The setup of a release pipeline in Claude Platform's Plugins API includes checking the content scan of the version you want served. To move off a version that the scan blocks, take the first case that fits:

1. Another stored version has the content you want: check that version's scan.
2. The plugin is not pinned and its served version is not withheld: complete the setup with the served version, then upload the new version as a build.
3. Otherwise, upload a new version and check its scan.

Members can lose a plugin that is not pinned yet after an upload.